`meeting.started` and `meeting.ended` are the Zoom webhook events that set a meeting's status in the meeting dashboard example of the Zoom plugin for Claude (`anthropics/knowledge-work-plugins`). The first sets `status` to `'in_progress'` and saves `payload.object.start_time`. The second sets `status` to `'ended'` and saves `payload.object.end_time` along with `payload.object.duration`, which the example logs in minutes.

```javascript
case 'meeting.started':
  meeting.status = 'in_progress';
  meeting.actual_start_time = payload.object.start_time;
  console.log(`✅ Meeting started: ${meeting.topic}`);
  break;
  
case 'meeting.ended':
  meeting.status = 'ended';
  meeting.end_time = payload.object.end_time;
  meeting.actual_duration = payload.object.duration;
  console.log(`🏁 Meeting ended: ${meeting.topic} (${meeting.actual_duration} min)`);
  break;
```